While drawing a data-flow chart for a museum audio-guide chatbot, an engineer reaches the box for short-lived cached data and pauses. Everything else on the chart is colored for the company's own encryption key. Should this box match?

It should get Anthropic's color. Customer-managed encryption keys (CMEK) on Claude Platform apply to data at rest. Two categories fall outside the customer's key and are encrypted with Anthropic's key:

- Data that isn't at rest.
- Data with a TTL (time to live) shorter than 24 hours.

Cache is an example of this kind of data. The features that store it stay available under CMEK, so the chatbot does not lose them. Message content and files, by contrast, belong in the part of the chart that the customer's key encrypts.